The HIPAA Privacy and Security Rules appear among the federal overlays that the use-case-triage skill, in Anthropic's claude-for-legal privacy-legal plugin, has Claude ask about early in its mandatory assessment check. The skill ties them to protected health information held by a covered entity or business associate. It summarizes them in three parts: substantive restrictions on use and disclosure, breach notification at 500+ records, and a BAA (business associate agreement) required for any vendor.